**Transcript search in Claude Code**

Transcript search is a Claude Code feature that version 2.1.83 added on March 25, 2026. It worked inside transcript mode, which is opened with `Ctrl+O`. Once in that mode, pressing `/` started a search, and the keys `n` and `N` stepped through the matches that the search found.